**Model IDs on Claude Models on Google Cloud (Google managed)**

Claude Models on Google Cloud (Google managed) is the Claude offering that Google operates as part of Google Cloud's Agent Platform. Each model there has an Agent Platform API model ID, the string that names it in a request. The IDs follow two patterns.

Claude 4.6 and later models use a plain name with no date:

| Family | IDs |
| --- | --- |
| Opus | `claude-opus-5-6`, `claude-opus-5-5`, `claude-opus-5`, `claude-opus-4-8`, `claude-opus-4-7`, `claude-opus-4-6` |
| Sonnet | `claude-sonnet-5-6`, `claude-sonnet-5-5`, `claude-sonnet-5`, `claude-sonnet-4-6` |
| Haiku | `claude-haiku-5-5` |
| Fable | `claude-fable-5-2`, `claude-fable-5-1`, `claude-fable-5` |
| Mythos (limited availability) | `claude-mythos-5-2`, `claude-mythos-5-1`, `claude-mythos-5` |

Older models add an `@` sign and a date. Claude Haiku 4.5 is `claude-haiku-4-5@20251001`. The other four dated IDs belong to deprecated models: `claude-opus-4-5@20251101` for Claude Opus 4.5, `claude-opus-4-1@20250805` for Claude Opus 4.1, `claude-opus-4@20250514` for Claude Opus 4, and `claude-sonnet-4@20250514` for Claude Sonnet 4.

Claude Mythos Preview stands apart from the numbered Mythos models. It is a research preview, described under Project Glasswing, and this offering makes it available to invited customers.

A correct ID does not mean that every region serves the model, because the selection of Claude models differs by region. Two places show what a region offers: a search for "Claude" in Model Garden, and Google Cloud's "Anthropic Claude models on Agent Platform" page.